**Claude changed some files and now I see "+12 -1" in the desktop app. What is that, and can I give feedback on a single line?**

That indicator appears in Claude Code Desktop, the Code tab of the Claude desktop app, after Claude edits files; `+12 -1` is an example of how it looks. Click it to open the diff view, which shows the modifications so you can review them file by file before committing.

Line-level feedback works too. In the diff view you can comment on specific lines, and Claude reads those comments and revises its work. If one renamed variable bothers you, leave a comment such as "Keep the original name here" on that line.